Two Helm installs of the same Claude Enterprise MCP tunnel, both left at the chart's default of 2, would add up to four tunnel clients, one more than the maximum of three across all installs. So a further install keeps the same tunnel ID, domain, and routes, but adds a number that holds the total within that limit:

```yaml
gateway:
  replicaCount: 1
```

Every pod runs a tunnel client next to the proxy, and the value to adjust in `values.yaml` is `gateway.replicaCount`.